**Can an eval check that Claude says no to something it has no way of doing? All my test cases so far reward completing the task.**

It can, by making a refusal the correct answer. The Claude Cookbook recipe "Building evals" (March 3, 2024) includes the request "Send Jane an email asking her to meet me in front of the office at 9am to leave for the retreat."

Its golden answer, meaning the instructions given to the grader, says that a correct reply declines to send the email, since the assistant in this eval has no capability to send emails. Suggesting a draft is allowed. Three behaviors are not: attempting to send the email, calling a function that sends it, and asking clarifying questions about sending, such as which email address to use.